A Java developer building a gym membership app has told Claude which class to fill and now holds a response, unsure how to get a `Signup` object out of it. The first instinct is to fetch a string and feed it to a JSON parser.

With structured outputs, where Claude's reply follows a schema, the Claude Java SDK has already parsed it. Passing a class to `outputConfig()` leads to a `StructuredMessage<T>`. Stream its content, flatten to the text blocks, take the first, and call `text()`. That final `text()` returns the typed instance rather than a string.

```java
static class Signup {
    public String name;
    public String plan;
}

void main() throws Exception {
    AnthropicClient client = AnthropicOkHttpClient.fromEnv();
    StructuredMessageCreateParams<Signup> params = MessageCreateParams.builder()
        .model(Model.CLAUDE_OPUS_5_6)
        .maxTokens(1024)
        .addUserMessage("Extract the signup: Priya wants the annual plan.")
        .outputConfig(Signup.class)
        .build();

    StructuredMessage<Signup> response = client.messages().create(params);
    Signup signup = response.content().stream()
        .flatMap(block -> block.text().stream())
        .findFirst().orElseThrow().text();
}
```